Hana, a data engineer, pasted a block of settings from a teammate into the file where she keeps her server shortcuts. Since then, Claude Desktop on her Windows laptop fails to connect to her remote machine.

Claude Desktop's SSH remote session connections fail if `ssh` rejects the user's `~/.ssh/config`. Hana can test the file without the app. Signed in as herself, she opens a Command Prompt window and runs this command with her own host in place of the example:

```
ssh -G build01.corp.example.com
```

If `ssh` accepts the file, it prints the host's settings. When the client that Claude Desktop uses isn't the first `ssh` on the `PATH`, she runs it by its full path, so that the test checks the right program.